Amara, a platform administrator, reviews a teammate's configuration change for a travel-booking agent on the Claude Agent SDK. It switches on export of full model requests and responses while leaving prompt and tool logging off, and the teammate assumes prompts and tool output therefore stay out of the telemetry.

That assumption is wrong. `OTEL_LOG_RAW_API_BODIES` exports Messages API request and response JSON as OpenTelemetry log events, and those bodies can include the entire conversation history. Extended-thinking content is redacted.

Enabling it implies consent to everything that three narrower variables would reveal: `OTEL_LOG_USER_PROMPTS` (prompt text), `OTEL_LOG_TOOL_DETAILS` (tool input arguments such as file paths and shell commands), and `OTEL_LOG_TOOL_CONTENT` (tool output such as file contents and Bash output). Amara should therefore judge the change as if all three were on, and leave it unset unless the observability pipeline is approved to store the data the agent handles.